Priyanka, an operations manager, opens the files of a search plugin her team wants to try and finds odd words with two tildes in front of them. She wonders whether someone left unfinished text behind.

She is reading the Enterprise Search plugin in Anthropic's knowledge-work-plugins repository on GitHub, which searches a company's email, chat, documents and wikis in one place. Its plugin files use `~~category` as a placeholder, a stand-in for whatever tool the user connects in that category. `~~chat` and `~~email` are two of them.

The placeholder exists because different users connect different products. `~~chat` might mean Slack, Microsoft Teams, or any other chat tool with an MCP server, the component through which a tool connects to the plugin. If Priyanka's company connects Microsoft Teams, `~~chat` refers to Teams.